**Q: `ANTHROPIC_API_KEY` is exported in my shell. Must I unset it before running `ant` with `--profile`, since API keys beat profiles?**

Not with the latest version of the `ant` CLI. You're thinking of the Anthropic SDK's normal credential order, in which `ANTHROPIC_API_KEY` and `ANTHROPIC_AUTH_TOKEN` rank above the `ANTHROPIC_PROFILE` variable. The `--profile` flag doesn't follow that order.

On the latest `ant`, API requests that use a profile (a named configuration file) passed with `--profile` ignore three environment variables: `ANTHROPIC_API_KEY`, `ANTHROPIC_AUTH_TOKEN`, and `ANTHROPIC_BASE_URL`. Your exported key therefore won't displace the profile you passed, and a base URL set in the environment won't apply to those requests either. This exception belongs to the flag, so selecting a profile through `ANTHROPIC_PROFILE` still follows the normal order.